**A conversation about an evening commit and the day it landed on**

Priya and Tomás were checking a report built on the Claude Code Analytics API, the Admin API endpoint that returns daily Claude Code metrics for a Claude Console organization.

*Priya:* Dana worked in Claude Code at 8 p.m. on September 8, and I don't see that session under September 8.

*Tomás:* Dana is seven hours behind UTC, so 8 p.m. for her is 3 a.m. UTC on September 9. Every date in this API is UTC. The `starting_at` parameter takes YYYY-MM-DD, means midnight UTC of that date, and returns that one day. Request this instead:

```
https://api.anthropic.com/v1/organizations/usage_report/claude_code?starting_at=2025-09-09
```

*Priya:* Suppose I had run that ten minutes after she finished.

*Tomás:* Her session would have been absent. Activity typically shows up within 1 hour of completing, and a response leaves out anything that isn't yet more than 1 hour old. That cutoff exists so that paging through results stays consistent.

*Priya:* So polling faster wouldn't give me a live view.

*Tomás:* No. The API offers daily aggregates only. If you need to watch usage in real time, define custom metrics or raise alerts, look at the OpenTelemetry integration for Claude Code.

*Priya:* And if we had noticed this months later, could we still look up September 9?

*Tomás:* Yes. Historical data is retained and stays reachable through the API, with no deletion period specified. One limit to remember is platform: the API is available on the Claude API, and Claude Platform on AWS customers view Claude Code usage on the **Usage** page in the Claude Console.